**More room for context above a question**

Wei Ling built a mod, an extension that draws interface elements in Claude Code, to show a checklist above the dialog where Claude asks the user a question. Her teammates mostly work in VS Code and on their phones, and she has been trimming the checklist to a dozen unformatted lines.

Claude Code 2.1.301 (October 15, 2026) loosened that for some surfaces. In VS Code and in the desktop and mobile apps, a tree that a mod draws above the question dialog became able to hold Markdown and up to 48 rows. The terminal keeps 12 plain rows.

Wei Ling can use Markdown and a longer list for colleagues in VS Code and the apps. For anyone running Claude Code in a terminal, she still has to plan around 12 rows of plain text.